Devon writes a quiz app for a reading club. His code glues the novel and the question into one long string, and he wants to separate the unchanging book from the short question so that the book can be reused.

Prompt caching in the Claude API stores prompt context for later calls. The single-turn pattern in the Claude Cookbook tutorial (August 14, 2024, `claude-sonnet-4-5`, Python SDK) uses two text blocks in one user message: the large document comes first and carries `cache_control`, and the question follows without it.

```python
MODEL_NAME = "claude-sonnet-4-5"

messages = [
    {
        "role": "user",
        "content": [
            {
                "type": "text",
                "text": "<book>" + book_content + "</book>",
                "cache_control": {"type": "ephemeral"},
            },
            {"type": "text", "text": "What is the title of this book? Only output the title."},
        ],
    }
]

response = client.messages.create(model=MODEL_NAME, max_tokens=300, messages=messages)
```

Here `client` is `anthropic.Anthropic()` and `book_content` holds the novel. The first call creates the cache entry; later calls with the same book block read it.